An onboarding checklist for a farm-equipment repair assistant says: "Go to platform.claude.com and enter your work email." Every new engineer who follows it gets stuck at that line.

The checklist is wrong for this product, which uses Claude Models on Google Cloud (Anthropic managed), the Claude API run by Anthropic and reached through a Google Cloud project. With this offering, an email address can't be used to sign in to the Anthropic organization. The corrected line sends people to the Claude page in the Google Cloud console (`https://console.cloud.google.com/agent-platform/claude-platform`), where they select the project, select **Anthropic managed**, and click **Open Claude Console**. Google Cloud checks their IAM access and redirects the browser to `platform.claude.com`, signed in to the organization.

The checklist should add one prerequisite: of the predefined IAM roles, only `roles/claude.admin` on the project opens the Claude Console.